**`claude plugin validate` and the `bin/` folder**

`claude plugin validate`, the Claude Code command for validating plugins, changed how it treats files in a plugin's `bin/` folder in version 2.1.346 (December 11, 2026). It reports them as a note, where it previously reported a warning. As a result, running the command with `--strict` no longer fails because of those files.